**When the instructions outgrow the command line**

Hana runs a nightly review job for an accounting product. The job launches Claude Code with several helper definitions written inline, and their instructions have grown too large to pass on the command line.

The file form of `--agents` solves it. That flag normally takes JSON defining subagents, specialized assistants, for the current session. In non-interactive mode it also accepts the path to a JSON file containing the same object. Hana moves the definitions into `agents.json` and runs:

```bash
claude -p --agents ./agents.json "Review my changes"
```

Two conditions apply. The machine needs Claude Code v2.1.281 or later, and the session must be non-interactive. If Hana passes the file path when starting an interactive session, Claude Code refuses it.